An agent is an AI that works toward a goal on its own, and one way to build it with Claude has three stages. Do the work with Claude once, save that work as a skill that can be triggered again, and then give the skill a schedule. The Claude Academy course AI Fluency for Scientists (beta) demonstrates this with a weekly report on what is new in your field, set to run every Monday at 9 a.m. Where your plan can't schedule work, you trigger the skill yourself each Monday.